**Porting a Managed Agent to Amazon Bedrock. It has a roster plus an advisor. What survives the move?**

Delegation to listed agents survives, in the older format. The advisor does not. On Amazon Bedrock, the `multiagent` field of Claude Managed Agents accepts only the `coordinator` type, so the roster has to be written this way (Python):

```python
multiagent = {"type": "coordinator", "agents": [reviewer.id, test_writer.id]}
```

Advisor models, which an agent consults mid-turn, are not available on Bedrock, so plan the agent without one. The newer `multiagent_20261001` type isn't accepted either. That also rules out dynamic workflows, where the server runs an agent-written program of many agents in the background, because a `coordinator` agent only delegates to the agents it lists and can't start workflow runs.